Will billing break for current customers if you edit a live Linked billing app and Anthropic hasn't approved the edit yet? No. In the Claude Platform OAuth beta, existing links stay, and requests billed to those customers keep going through. Two things do differ until approval. Adjusting a spend cap follows the rules that apply to caps while testing. And unlinking is harder to reverse, because the only way for that customer to link again is through a person on the app's **Test users** list.